Halfway through a tutoring session, Omar's app needs to tell Claude that the student has moved on to fractions. His workaround is to glue that note onto the student's next message, which muddles who said what.

The beta Messages API (`POST /v1/messages`) accepts `role: "system"` messages inside the `messages` array, alongside `user` and `assistant` messages, so the note can be its own entry:

```json
[
  {"role": "user", "content": "What's next?"},
  {"role": "system", "content": "The lesson topic is now fractions."}
]
```

A system message's `content` is optional. It can be a string, as above, or an array of text blocks, tool addition blocks and tool removal blocks. A tool removal block (`type: "tool_removal"`) withdraws a tool, which is no longer offered to the model from that point in the conversation onward.